Whatever an artifact captures through a camera or microphone can be saved, sent to Claude, or sent to others who have the same artifact open. In Claude Desktop on 3P (third-party mode), whether artifacts may ask each person for that access is set by the boolean `artifactsDeviceAccessEnabled`, shown as "Allow artifacts to use devices" and supported from version 20.3155.0. Live artifacts (interactive pages) are what it covers on a device. Motion access can also be requested in a browser.